Flat or nested is a choice you make through class design when using Claude structured outputs with the Claude Java SDK. Compare these two outputs:

```json
{ "a": "hello", "b": "world" }
```

```json
{ "composedA": { "a": "hello" }, "composedB": { "b": "world" } }
```

The first has base and derived properties side by side. It comes from inheritance, where `Derived` (field `b`) extends `Base` (field `a`). The second wraps each value in its own object. It comes from composition, where class `Composed` holds fields `composedA` and `composedB` of class types `A` and `B`.